**MCP TypeScript, Swift and Go SDKs: extension support notes**

The MCP TypeScript SDK supports MCP Apps, the Model Context Protocol (MCP) extension for inline interactive HTML interfaces, via the `modelcontextprotocol/ext-apps` repository. The MCP Swift SDK has partial support for MCP Apps. The MCP Go SDK has partial support for OAuth Client Credentials, the extension for machine-to-machine auth without interactive user login. These entries come from the community-maintained Extension Support Matrix. The `ext-auth` repository gives the latest implementation status for the auth extensions.